**We already have ZDR on the Claude API, and I just created a second organization under the same account for a new product. It inherits ZDR, doesn't it?**

It doesn't. Zero data retention (ZDR) is enabled one organization at a time, and sharing an account with a ZDR organization doesn't automatically carry the arrangement over. Your Anthropic account team has to enable it for every new organization, so ask them to do that for the second one.

This per-organization rule holds on the Claude API, Claude Platform on AWS, and Claude Models on Google Cloud (Anthropic managed). For Claude in Microsoft Foundry, the guidance on Legacy ZDR in Foundry says where ZDR is enabled.